Olu runs a Model Context Protocol (MCP) server for a transit agency. Its tool list rarely changes, but one resource holding live arrival times goes out of date almost at once. He needs to tell clients to keep the first for a while and never trust an old copy of the second.

The `ttlMs` field in the MCP specification (version 2026-07-28) handles both. Servers must provide a value that is `>= 0`. A positive number means the client should treat the result as fresh for that many milliseconds after receiving it, so `ttlMs: 300000` on his `tools/list` result gives five minutes. A value of `0` means the response should be considered immediately stale, and the client may re-fetch every time it needs the result. Olu sets `0` on the `resources/read` result for arrival times and never sends a negative number.